**Q: How does the Common Room watchlist skill spot a champion or buyer who has left one of my accounts?**

It queries the champion set, identified by its tag through `memberLabelId` or by a contact segment through `memberSegmentId`. That segment must not be defined by current company. The filter is `memberJobChangedAt` in the last 90 days, and the query requests `currentCompany`, `previousCompany` and `jobChangeDate` in its properties, since they aren't returned by default.

The skill never scopes this query by the watched accounts, because a contact who left no longer matches their old company. With no champion set, departures can't be found, and Claude is told to say so.